Turning a Claude chat into projects, tasks and timelines that teammates can see and carry out is one use Anthropic described when it announced interactive connectors on January 26, 2026. These connectors are tools that open within the conversation using MCP Apps. Building and updating project timelines is part of the same connector, and both the connector and the place where the team executes the work are Asana.